Before letting any tool near a client's advertising, freelance marketer Dana asks one question: could a loosely worded request start spending money or alter settings before she has looked at it?

For "OG for Google Ads: Manage, Audit & Report", a plugin in the Claude marketplace that manages a live Google Ads account in plain words, the listing gives two answers. It states: "New campaigns start paused, and account changes show a preview first."

The first part applies when Dana creates a campaign through the plugin. According to the listing, that campaign begins in a paused state, so it is not running when it is created. The second part applies to account changes, and the plugin's listed abilities include changing budgets and bids and adding negative keywords. The listing says a preview appears first, so Dana can see a change ahead of time.